# Onboarding note: your first day in the Claude Console on Claude Platform on AWS

Welcome to the team. We use Claude through Claude Platform on AWS, and you will work in the standard Claude Console at `platform.claude.com`. You enter it from AWS, because access is federated through AWS IAM.

**Getting in.** Begin by assuming an IAM role that holds `aws-external-anthropic:AssumeConsole`. In the AWS Console, go to the Claude Platform on AWS page, select **Admin** or **Developer**, and click **Sign in**. AWS issues a JWT and redirects your browser to `platform.claude.com`. On your first sign-in, the platform provisions your Claude Console user just-in-time.

**Confirming where you are.** Look at the bottom-left of the sidebar for the **Account managed by AWS** indicator. It appears when you sign in from the AWS Console, and the Console is then scoped to our Claude Platform on AWS organization.

**What the Console offers.** It provides usage analytics, cost breakdowns, rate limit visibility, and workspace management. It also has pages for files, Agent Skills, and batch jobs, and for Claude Managed Agents resources: agents, sessions, environments, credential vaults, memory stores, and webhooks.

**What you will not find.** Three pages are unavailable on this platform, and each job is done somewhere else:

- There is no **API keys** page. Keys are managed in the AWS Console under **Claude Platform on AWS → API keys**.
- There is no **Members** page. AWS IAM manages access.
- There is no **Claude Code** page. Claude Code usage appears on the **Usage** page.

The Console does not support organization switching on this platform. To reach a different organization, sign out and reauthenticate through the AWS Console with the IAM role for that organization's AWS account.